**A permission rule that never seems to apply**

Over several months, Oksana's data team has piled up rules about which commands Claude Code may run. One rule she wrote last week appears to do nothing, and she has been deleting lines one at a time to find out why.

Claude Code can diagnose this for her. Version 2.1.3 (January 9, 2026) added detection of unreachable permission rules, meaning rules that can never take effect. The warnings appeared in two places: in the `/doctor` command and right after saving rules. Each warning included the source of the rule, so she can tell where it was defined, together with actionable guidance on fixing it.

Oksana types `/doctor` in a session on 2.1.3 or later, reads where the flagged rule comes from and follows the guidance. When she saves edited rules, she checks for the same kind of warning.